**Q: `claude plugin eval` or skill-creator? Same thing? Can I reuse one eval file for both?**

They do a similar job but aren't the same, and no, the files don't carry over. Both automate the baseline comparison in Claude Code, meaning prompts are run with a skill and without it so the results can be compared. Pick `claude plugin eval` when the skill ships in a plugin. Pick the skill-creator plugin when you're iterating on one skill inside a Claude Code conversation. The skill-creator plugin keeps its test cases in its own `evals/evals.json` format, and that format isn't interchangeable with the one `claude plugin eval` uses.